A logistics firm runs a dispatch service in Go, a customer portal in PHP and a warehouse back end in Java. The architect wants each service to let Claude call internal functions, and she worries that only the Python team will get ready-made help while everyone else hand-writes the call-and-respond loop.

The tool runner covers all three services. It is a beta helper that runs tools when Claude calls them, handles the request/response cycle and manages conversation state. Seven Anthropic SDKs include it:

- Python
- TypeScript
- C#
- Go
- Java
- PHP
- Ruby

Each of her teams can therefore stay in its own language: the Go, PHP and Java developers define tools with their SDK's helpers and then use the tool runner to run them. Tool signatures depend on the SDK, so each team follows its own language's conventions.